A slow database write should not make a Claude user wait. In Inference hooks, available only to Claude Enterprise organizations, Anthropic waits for the server's verdict within a timeout that an administrator sets between 1 and 10,000ms (5,000ms by default), and a timeout counts as a webhook failure. When a server only archives transcripts, its answer is known in advance, so it can reply immediately and store the frame afterward, outside the user's critical path. That sequence is the recommended design for an always-allow archiving server.